Suppose a desktop agent runs on Claude Opus 4.7, Claude Opus 4.6, Claude Sonnet 4.6, or Claude Opus 4.5 (deprecated on Anthropic-operated platforms). These four models support computer use through one beta tool version only. That same version also works with Claude Opus 4.8, Claude Opus 5, Claude Sonnet 5, Claude Fable 5, Claude Mythos 5, Claude Fable 5.1, and Claude Mythos 5.1. It is `computer_20251124`, and every request that declares it must carry the `computer-use-2025-11-24` beta header.